A solo practitioner handles commercial contracts for six small businesses. When she moves from one client's vendor deal to another client's NDA, she wants details from the first to stay out of the work on the second.

The Commercial Counsel plugin in Anthropic's claude-for-legal repository offers matter workspaces for this. A matter workspace isolates each client or matter so that context does not leak across them. They are managed with one command:

```
/commercial-legal:matter-workspace
```

Its options are new, list, switch, close and none. She could create a workspace for each client or matter, list the ones that exist, switch before picking up different work, and close a workspace when a matter ends. The feature is meant for multi-client private practice only, which describes her situation. An in-house team working for a single company falls outside its stated purpose.